**Worked example: which IDs get a `tool_result`?**

An agent on the Claude API offers a weather tool, `get_weather`, marked `defer_loading: true` so that it loads only after a search discovers it. The reply you owe depends on who ran the search.

**Case A: built-in tool search.** The assistant content includes these blocks:

- `server_tool_use`, ID `srvtoolu_01ABC123`: the search call
- `tool_search_tool_result`: a `tool_reference` naming `get_weather`
- `tool_use`, ID `toolu_01XYZ789`: the call to `get_weather`

Only the last one needs an answer. The next request repeats the assistant content untouched, both search blocks included, and adds a user message holding a `tool_result` whose `tool_use_id` is `toolu_01XYZ789`. Its `tools` array is the same as before: the search tool and all deferred definitions. Adding a result for `srvtoolu_01ABC123` would get the request rejected.

**Case B: your own search tool.** Suppose your client runs the search, for example with embeddings. Claude's call to it does need a reply from you, in the standard format with references as content:

```json
{
  "type": "tool_result",
  "tool_use_id": "toolu_your_tool_id",
  "content": [{ "type": "tool_reference", "tool_name": "get_weather" }]
}
```

Don't imitate the `tool_search_tool_result` block from Case A. That format is used internally by Anthropic's server-side search, and custom implementations use the plain `tool_result`.

**A later turn.** The user now asks about a second city. Because the API expands `tool_reference` blocks across the whole conversation history, the earlier reference still gives Claude the `get_weather` definition, and Claude can call the tool again without repeating the search.